The base URL for the beta Safety Cases API is chosen by platform. With Claude API credentials, requests go to `https://api.anthropic.com`. On Claude Platform on AWS, any region's base URL works, because each one returns the Safety Cases of every region. On Claude Models on Google Cloud (Anthropic managed), take the base URL without the workspace and append the API's path, such as `/v1/compliance/review/cases`.